The "Clean NDA rule" is one of the output rules in the nda-review skill, part of Anthropic's commercial-legal plugin. It applies when an NDA passes all checks with no flags. In that case the Executive Summary should say only "No red flags identified. Route for signature per standard process." The rule also tells Claude not to produce a lengthy report for such an NDA.